**Where do admins control whether people can install Claude artifacts as apps?**

*I own our Team plan. A colleague says artifacts can be installed as apps now, but I can't find any switch for it. Where should I look?*

Open Organization settings > Artifacts. On Claude Team and Enterprise plans, installing artifacts as apps is a beta governed by three settings there: Install as app, App permissions, and Full access to the computer. You need to be an Owner or Primary Owner, or hold an Enterprise custom role with the appropriate admin permissions.

When those three settings are missing from the page, the beta hasn't reached your organization yet. Once they appear, don't expect a toggle to land instantly, because a change takes up to about an hour.